**I was reading up on EFS storage, keys, Transcripts and Safety Cases, and it all talks about the Claude Console. We're on Google Cloud's Agent Platform, though. How do I find out how these work for us?**

Ask your Anthropic account team. The general Enterprise Frontier Safeguards (EFS) pages on those four topics are written about the Claude Console, which explains what you noticed. Customers who use EFS on Google Cloud's Agent Platform are directed to the account team for storage, keys, Transcripts, and Safety Cases. This is the same team that you contact for access to EFS, which is in beta, and for the setup guide, so you can raise these questions in that conversation.